**The same three IDs 404 every night and clog my backlog. Drop them?**

Probably yes. When the Claude Compliance API answers 404 Not Found and the message names a resource, the usual meaning is that the resource was deleted or never existed. Such an item should come out of your queue instead of being tried again on the next run.

Read the messages for those three before purging them, though. The guidance for 404 is "usually no retry", and some 404 responses are exceptions that mean something else. A reasonable design removes an item when the message names that resource and sets any other 404 aside for a person to examine.